**I had AI redo an analysis I'd finished by hand. What should I look at when I grade it?**

Ask three questions, drawn from the delegation diligence loop in Claude Academy's Claude 101 course, which tests AI on data you've already analyzed:

- What did the AI produce?
- How did it approach the task?
- How did it communicate its findings?

The first question compares its output with your known results. The second looks at the process it used to get there, and the third at the way it reported what it found. Working through all three makes the evaluation systematic. The gaps you find are what you use to refine your delegation before testing again.